**Question dialogs that no longer move on by themselves**

Continuing past an unanswered question after a period of idleness became an opt-in behavior in Claude Code on July 3, 2026, with version 2.1.200. Users who wanted such an idle timeout had to enable it in `/config`, because automatic continuation was no longer the default. The dialogs affected by this change were the `AskUserQuestion` dialogs.